**After upgrading the Anthropic Java SDK, my async callbacks show different thread names in the logs, and once or twice a callback ran on the thread that made the call. Is that a bug?**

It matches a deliberate change. Version 3.12.0 of the Anthropic Java SDK (2026-11-20) moved async requests onto a dedicated pool of up to 64 threads. Callbacks chained onto the futures that those requests return moved to the same pool. Before that release, this work ran on the HTTP client's threads or on the common pool, which explains the new names in your logs.

The pool has a ceiling. When all 64 threads are busy, a piece of work runs in whichever thread submits it, and that can be the thread that made the call. If your callbacks block, supply your own executor through the `completionExecutor` client option, added in the same version.